**Worked example: integrating scRNA-seq batches with and without labels**

Suppose a researcher has scRNA-seq data from several batches in an AnnData object called `adata` and wants to integrate them using the scvi-tools skill from Anthropic's bio-research plugin.

She begins with the skill's decision tree, which asks whether cell type labels exist. Her cells are unlabeled, so the tree sends her to scVI and the file `references/scrna_integration.md`. Had the cells carried labels, the recommendation would have been scANVI, with `references/label_transfer.md` as the reference.

Next she checks the data against the skill's three critical requirements. The counts must be raw integers, the gene set should be 2000-4000 highly variable genes (HVGs), and integration needs batch information supplied through `batch_key`. Her data has not been normalized yet, so this is the moment to act on the first requirement. She stores a copy of the counts in a layer and registers that layer, using the skill's code:

```python
adata.layers["counts"] = adata.X.copy()  # Before normalization
scvi.model.SCVI.setup_anndata(adata, layer="counts")
```

For the rest of her custom workflow she can import helpers from the skill's `scripts/model_utils.py`. Quality control, HVG selection and layer setup are the job of `prepare_adata()`. If she wants a suggestion for the best model to set beside the tree's answer, `auto_select_model()` provides one. Training goes through `train_scvi()`, which trains scVI or scANVI, so the same function would serve her on either branch of the label question.